The URL prefix `/v1/organizations/*` on `https://api.anthropic.com` marks a request as belonging to Anthropic's Admin API. Endpoints under it act on the organization's own setup and never send a message to Claude. Their scope includes members and the roles they hold, invites, workspaces and workspace membership, API keys, and service accounts. Reporting lives there too, in the form of rate limit reports and usage and cost reports, along with workload identity federation (WIF) and customer-managed encryption keys (CMEK).